**`wrangler secret put`**

`npx wrangler secret put` stores a secret for a Cloudflare Workers MCP (Model Context Protocol) server. Anthropic's `build-mcp-server` skill uses it for upstream API keys, with `UPSTREAM_API_KEY` as the secret's name:

```bash
npx wrangler secret put UPSTREAM_API_KEY
```

Once stored, the value is read as `env.UPSTREAM_API_KEY` inside `init()`, the method in which the scaffold's server class registers its tools.